A court order arrives in one of Jamal's cases at the civil rights clinic, setting a response date. He wants to record it properly and asks what information to have ready.

He runs `/deadlines --add`, part of the legal-clinic plugin in Anthropic's claude-for-legal repository. The mode captures the case ID and name, the practice area, and a type chosen from filing, hearing, statute-of-limitations, discovery, cure-period, response, notice or other. It also takes a one-line description of what is due, the due date with time and timezone if applicable, the owner student responsible, and where the deadline came from, such as a court order, a statute like 8 USC § 1229a, or a cure period in a contract. Jamal does not need to invent an identifier, because the skill generates the `id` slug automatically:

```
[case]-[short-desc]-[YYYY-MM]
```